Two weeks after putting his recital schedule online, a piano teacher learns that the date has moved. Parents already have the link, and he would prefer not to send a new one. He also wants the page gone once the recital is over.

He published the schedule with Build Once AI Pages, a Claude marketplace plugin that publishes and hosts web pages from an AI, each at its own address. The plugin's listing covers both of his needs in one sentence: "Update it at the same address or take it down later." Because an update keeps the address, the link that the parents hold stays the right one after he corrects the date. When the recital has passed, he can take the page down.